**Grouping token counts by model**

Splitting token use by model after a retried refusal requires a model name next to each set of counts. The Claude API supplies that pairing for server-side fallback (beta). For every attempt it reports `model` and `type`, then `input_tokens` and `output_tokens`, and for caching `cache_read_input_tokens` and `cache_creation_input_tokens`. The four counts belong to that attempt alone, so they can be matched to that model's prices when the attempt is billable. All six values make up one entry of `usage.iterations`.